# How to check a Claude Code marketplace before you publish it

A marketplace is a catalog of Claude Code plugins, described in `.claude-plugin/marketplace.json`. These steps catch structural mistakes in that file and in the local plugins it lists.

1. **Run the validator from the marketplace directory.**

   ```shell
   claude plugin validate .
   ```

   The command checks the marketplace file, and it also validates every entry whose `source` is a local path. Problems inside one of those plugins use the ordinary plugin messages with `plugins[N] plugin.json →` in front, where `N` is the entry's index.

2. **Resolve name collisions.** `Duplicate plugin name "<name>" found in marketplace` is an error. Two entries share a `name`, so rename one until each is unique.

3. **Remove parent-directory segments.** `Path contains "..": <path>` under `plugins[N].source` is also an error. Rewrite the path relative to the marketplace root with no `..` in it.

4. **Align the versions.** The warning `Entry declares version "<a>" but <path>/plugin.json says "<b>"` means that the entry and the plugin's own manifest disagree. Change the entry, because `plugin.json` is the authoritative value at install time.

5. **Fill in what is empty.** `Marketplace has no plugins defined` is a warning that clears once `plugins` holds at least one entry. `No marketplace description provided` is a warning that clears once the file has a top-level `description`.

6. **Run the command again** after each fix until it prints no errors.